Someone looking through deployment runs for a clue about why a cron job ended may find no failed entry at all. In Claude Managed Agents (beta), that happens when the scheduled deployment lost its agent. If the agent was deleted, the following scheduled trigger noticed the absence and archived the deployment. If the agent was archived, the deployment was archived along with it in that one operation. Both are cases of a deployment archived through its agent, and they write no run record.